**Q: No Anthropic credentials on this machine. Submitted a problem report from the Claude Code VS Code extension anyway. Where did it go, and are my keys in it?**

It stayed on your computer. Without Anthropic credentials, or on a third-party provider, submitting the report writes it as a local archive in this directory:

```text
~/.claude/feedback-bundles/
```

Claude Code redacts known API key and token patterns when it saves the archive. The redaction is pattern-based, so it covers the key and token patterns that Claude Code knows. Saving a report locally requires Claude Code v2.1.284 or later. The submission sent nothing to Anthropic.